Both `authentication service unavailable` and `HTTP 503 Service Unavailable` have the same remedy when the tunnel client for an MCP tunnel in Claude Enterprise logs them: let the tunnel client retry. Creating or swapping in a new token doesn't help with either message. That separates them from `HTTP 401 Unauthorized`, where you check the token's status on the tunnel's page and replace the connect token.